**Q: If I let Claude rank my documents, I can throw out the vector database, right?**

No, the approach in the Claude Cookbook guide "Retrieval augmented generation" (July 2, 2024) uses both together. It combines vector-based retrieval with LLM reranking, in which a language model reorders search results by relevance. The vector database goes first and casts a wide net, returning more documents than the answer needs (20 by default in the guide's Python code). Claude, called as `claude-haiku-5-5`, then narrows that larger set to the most pertinent documents (3 by default). Claude only chooses among the candidates that vector search returned. The aim of pairing the two stages is more accurate and contextually appropriate answers to user queries.